# How to find an artifact's title from a `claude_artifact_published` activity

A `claude_artifact_published` activity in the Compliance API feed (GET `/v1/compliance/activities`) no longer tells you what the artifact is called. Its `title` field is deprecated and not populated. Its `description` field is also unpopulated, because the gallery-card description supplied at publish time is deliberately left out of the feed. The title has to be looked up.

1. Read two fields from the activity: `claude_published_artifact_id`, and the optional `claude_artifact_version_id`, which names the version that the publish recorded as live. The version id is absent when the publish isn't linked to an artifact version, and without it you have nothing to match.
2. Check the prefix of `claude_published_artifact_id`. An id that starts with `cart_` belongs to a Code Artifact.
3. For a Code Artifact, locate the artifact in List Code Artifacts. In its `versions` entries, pick the one whose `id` equals `claude_artifact_version_id`, and take that entry's `name` as the title. The entry is available only while that version is still retained. If `name` is identical to the version id, the title is no longer kept.
4. For any other artifact, pass `claude_artifact_version_id` to Get artifact metadata.

Neither route works after the artifact has been deleted.

When no title can be recovered, the activity still gives you material for a label. `artifact_type` says what kind of artifact it was (code, html, react and so on), and the optional `is_redeploy` separates an update of an existing artifact (`true`) from the publish that created it (`false`).